**Choosing the right beta value for attestations**

Sofia maintains the account system of an app built on Claude Platform. She wants to record an attestation on a user's profile and withdraw it later. Her script, which uses Anthropic's `ant` CLI, still passes `user-profiles-2026-09-04`, and the responses do not match the upgraded types.

The field she needs is `policy_attestations` on the beta user profiles resource. As of version 2.17.0 (2026-12-07), reading or writing it required passing the beta value `platform-efs-attestation-2026-11-05`. The resource no longer sent a beta value by default, so she has to supply it. Each value in the field is an object, or null to withdraw it.

The eligibility list methods (list, retrieve, download) send that beta value themselves. Her mismatch comes from the old value: passing `user-profiles-2026-08-18` or `user-profiles-2026-09-04` returns the older format, which the updated types do not describe.